Grace, an office manager, finds that Cowork tasks on her Windows PC fail and that the workspace sometimes won't start. She has restarted and reinstalled Claude Desktop twice with no result.

Her symptoms match a known issue. A Windows update released September 8, 2026 (including KB5124008) stopped Cowork from reaching files when it ran on a Windows PC. It affected Cowork sessions that ran on the computer rather than in the cloud, Cowork on third-party inference deployments, and Chat sessions on those deployments that used advanced file analysis. Cloud sessions and Claude Code, including the Code tab, were not affected. The cause was a change in Windows, so restarting or reinstalling Claude did not help. The issue was resolved on September 14, 2026, by a Microsoft update. Grace should install the latest Windows update and restart her PC.